One to two minutes is the wait to expect for either of two files in the Claude Cookbook's financial applications notebook (October 15, 2025): a simple Excel dashboard with 2 sheets, or an executive PowerPoint presentation with 4 slides. These are the notebook's estimates for those examples, run with `claude-sonnet-5-5` over the beta API. Both files are produced by Claude Skills, `xlsx` for the workbook and `pptx` for the slides.